Having the server handle a refusal by falling back to another model is a beta feature of the Claude API, and a Rust program opts in with two chained calls. One sets the fallback field, `.fallbacks(BetaFallbacksParam::Default)`. The other supplies the header, which the `anthropic` crate (in beta) never adds automatically. Both belong on the beta `MessageCreateParams`, and the name for the header is `server-side-fallback-2026-07-01`.

```rust
use anthropic::types::beta::messages::BetaFallbacksParam;

let params = params
    .fallbacks(BetaFallbacksParam::Default)
    .add_beta("server-side-fallback-2026-07-01");
```